**Live artifacts, designs and slide decks in Chat (Claude Desktop on 3P)**

Live artifacts are interactive pages that Claude can make in a Chat conversation in Claude Desktop on third-party (3P). Designs and slide decks can be made there too, but only where Design and Slides has been turned on. In Claude Desktop 20.3155.0 or later, Claude can additionally list, read and change the live artifacts, designs and slide decks that other chats and tasks made on the device.